Under Claude API version `2026-10-21`, the Messages API began refusing `text` blocks that carry a non-empty `citations` array when they appear in a `user` message. Such a request returns a 400 error. The restriction covers both positions the block can take: sent directly in the `user` message, or nested inside a `search_result` block in that message. The version is chosen with the `anthropic-version` request header.